**Q: What are the first stages of a binder-gauntlet run, and which of them need a GPU?**

The binder-gauntlet step catalogue, `steps.md` in Anthropic's life-sciences repository on GitHub, splits the loop of designing and screening miniprotein binders into numbered steps. It opens with these five:

- Step 0, target preparation, runs on CPU.
- Step 1, backbone generation, runs on GPU.
- Step 2, sequence design, is a light GPU step.
- Step 3, complex re-prediction, runs on GPU and takes the bulk of the time.
- Step 4, scoring, pose agreement and clustering, runs on CPU.

Of these five, steps 1 to 3 need a GPU, and step 3 is the one to budget for. Two more steps follow: in-loop checks from the binder-gauntlet skill (step 5) and a final pass with a held-out predictor (step 6).